If you read Claude Code's `stream-json` output and find the `decision_reason` "no approval surface in this session; permission request denied automatically", a call that needed approval was refused without a prompt. Runs that emit a `permission_denied` message are the ones that report this reason. The setting behind it is `permissions.denyInsteadOfPrompting`, which keeps a session running when nobody is there to answer prompts and which needs Claude Code v2.1.319 or later.